`CodeExecutionOutputBlock` and `CodeExecutionOutputBlockParam` are object types in the Claude Messages API with the same two fields. The `type` field is the string `"code_execution_output"`, and the `file_id` field is a string. `CodeExecutionOutputBlock` also lists `code_execution_output` as the default for `type`, while the param version lists no default.

```text
type: "code_execution_output"
file_id: string
```